**`sensitivity_labels` reports only what the file says (Inference hooks)**

`sensitivity_labels` in an Inference hooks file frame reports what the uploaded file says about its Microsoft Purview labels. File frames are the upload requests that a Claude Enterprise organization's AI security server receives when file checks, which are in beta, are on. A label is only text in the file, so anyone who can edit the file can change or remove one. This is one of the reasons the server treats a file frame as untrusted input.